Nine optional keys describe network behavior for sandboxed Bash commands in the Python Agent SDK. Three concern domains: `allowedDomains`, `deniedDomains` and `allowManagedDomainsOnly`. Two concern sockets: `allowUnixSockets` and `allowAllUnixSockets`. Two set proxy ports: `httpProxyPort` and `socksProxyPort`. The remaining pair is `allowLocalBinding` and `allowMachLookup`. You include only the ones you need, since the type that defines them is a `TypedDict` declared with `total=False`. That type is `SandboxNetworkConfig`.

```python
sandbox_settings = {
    "enabled": True,
    "network": {"allowLocalBinding": True},  # one key is enough
}
```